**One result format for quick lookups too**

A recipe app has only fast tools, such as an ingredient lookup. Its developer wants every result to state plainly whether it succeeded, and asks whether that means adopting the machinery for slow background calls.

It doesn't. On the Claude API, the `status` field of a `tool_result` is used by async tools, but the first result of any tool that the application runs can carry `completed` or `failed`. Both values end the call, and such a call doesn't need the wait tool, which Claude uses to pause for pending results.

```json
{
  "type": "tool_result",
  "tool_use_id": "toolu_01",
  "content": "Saffron: 2 jars in the pantry.",
  "status": "completed"
}
```

For errors, the app sends `failed` with non-empty text content. It must leave `is_error` off any block that has `status`.